A maintainer of a kiosk application worries about cleanup. His C# code owns an object that allocates a native C++ object, and other developers on the team may forget to release it explicitly.

The basic C++/CLI wrapper pattern in the Zoom plugin's UI Integration Guide for Zoom Video SDK Windows, in Anthropic's knowledge-work-plugins repository, defines two cleanup members. The destructor `~ManagedWrapper()` corresponds to `IDisposable.Dispose`, and the finalizer `!ManagedWrapper()` is its fallback.

```cpp
ManagedWrapper::~ManagedWrapper() {
    this->!ManagedWrapper();  // Call finalizer
    m_disposed = true;
}

ManagedWrapper::!ManagedWrapper() {
    if (m_pNative) {
        delete m_pNative;
        m_pNative = nullptr;
    }
}
```

The destructor calls the finalizer and then sets the `m_disposed` flag. The finalizer deletes the native pointer `m_pNative` only if it is set, then resets it to `nullptr`. Both routes therefore run the same deletion code.